Svetlana develops a weather assistant on Google Cloud (Google managed). To estimate request size she counts the words in the user's question, which ignores her system instructions and tool definition.

Claude's Token Count API (beta reference) counts a Message's tokens, tools included, without creating it. The body sent to `count-tokens:rawPredict` takes `anthropic_version`, `model` and `messages`, plus `system` as an array of text blocks, `thinking`, and `tools`, where each tool has a `name` and an `input_schema`:

```json
{
  "anthropic_version": "2026-10-21",
  "model": "claude-opus-5-5",
  "messages": [{"content": "Hello, world", "role": "user"}],
  "system": [{"text": "Today's date is 2024-06-01.", "type": "text"}],
  "thinking": {"type": "adaptive"},
  "tools": [{
    "input_schema": {
      "type": "object",
      "properties": {"location": {"type": "string"}},
      "required": ["location"]
    },
    "name": "name"
  }]
}
```

Svetlana puts her real system text and tool into these fields and retires the word counter.